**Claude 2 was the first Claude model on Bedrock, right?**

It wasn't. Two earlier models were there from the start. When Amazon Bedrock launched in April 2023, Claude 1.3 and Claude Instant were among the first foundation models available to Amazon Web Services (AWS) customers. Anthropic's announcement that Claude 2 was available on Amazon Bedrock came months later, on August 23, 2023. Amazon Bedrock is a fully managed service that gives businesses access to leading foundation models via an API.